# Reference: which credentials can bill a linked customer

Every Claude API request billed to a customer under linked billing (Claude Platform OAuth, beta) must carry an accepted credential. When one returns 403 `user_profile_not_billable`, the credential is the first thing to inspect. The operator service account is the service account chosen to operate your OAuth app.

| Credential | Outcome | Fix |
| --- | --- | --- |
| API key not bound to a service account | Refused | Use the operator service account or a customer's access token |
| Service account operating no OAuth app, such as a replaced operator | Refused | Same |
| Operator service account alone, operator-only authentication turned off | Refused, even for a **Linked** customer | Send that customer's own access token |
| Customer's access token | An accepted kind of credential | Refresh the OAuth tokens first if it has expired |

## When a new link is needed

Only the third row can lead to relinking. With operator-only authentication off, you depend on the customer's tokens. If you have no refresh token for them, or refreshing returns `invalid_grant`, link the customer again.

In all other cases, a second link to the same organization changes nothing. The first two rows are errors in your request. An organization that doesn't pay Anthropic directly, or that has no billing set up, remains in that state after another approval.

## When nothing in the table applies

Ask the customer how their organization pays for Claude API usage. If that checks out, the customer shows as **Linked**, and the request is correct, the cause is something only Anthropic can see. Send the ID of a refused request to Anthropic support or, if you have one, your Anthropic account team.